Hundreds of tiny network fee entries from one Ethereum wallet crowd a treasury accountant's ledger, and he asks what must be specified at minimum to collapse them. The answer is a TRES Finance rollup rule, which aggregates repetitive sub-transactions into one entry per day or month. According to the tres-rollup-rules skill in the TRES Finance plugin for Claude Code, the `RollupRule` object has five required fields:

- `internalAccountId`: the wallet, as an integer
- `assetId`: the asset key
- `platform`: an enum
- `balanceFactor`: INFLOW or OUTFLOW
- `fees`: INCLUDE, EXCLUDE or ONLY

The first four define which sub-transactions the rule claims. For his outgoing fees, the object looks like this:

```json
{
  "internalAccountId": 123,
  "assetId": "ethereum_native",
  "platform": "ETHEREUM",
  "balanceFactor": "OUTFLOW",
  "fees": "ONLY"
}
```

Here `ONLY` selects just the fee sub-transactions, both GAS and FEE. `INCLUDE` would take transactions with their fees, and `EXCLUDE` transactions without them.